Redirects are not followed by the new Kubernetes dispatcher that you get when upgrading self-hosted Claude Managed Agents from 0.16.0 or earlier. If the address in the dispatcher's `ANTHROPIC_BASE_URL` responds with one, requests to the new release can fail, so replace the value with your server's final address. The dispatcher manages sandboxes and can delete sessions' files if that variable changes while it is running, so stop it before making the edit.